A travel-gear seller wants her avatar indoors in a sweater for the opening line and outdoors in a rain jacket for the close. QuickDesign's UGC video pipeline, in the anthropics/claude-plugins-community repository, rules that plan out. Between Seedance 2.0 reference-to-video segments it allows only the angle, the framing or the facial expression to change. Altering wardrobe, setting or lighting breaks visual continuity. Two prompt habits hold everything else in place. When a reference image is edited with nano-banana-2, the prompt pins identity with "Same person, same outfit, same setting, same lighting, same props." and states only the change, such as "3/4 side profile from the right" or "looking surprised, eyes wider". Each segment's video prompt opens with `@Image1 in the same exact setting throughout.`, where `@Image1` labels the reference image, and that line handles location continuity.